After finding a tile or vinyl flooring product and getting an instant quote in Claude, a user may want to store them or ask a salesperson about pricing. Products and instant quotes can be saved to Flume projects, while pricing requests and messages can be sent to Flume's sales team. The tool that does both is the Flume plugin, listed in the Claude marketplace on claude.com.